# Comparative Versus Implied Claims

Two categories in the marketing-claims-review skill, from the product-legal plugin of Anthropic's claude-for-legal repository, concern what copy says about others or leaves a reader to conclude.

| | Comparative claims | Implied claims |
|---|---|---|
| What they are | Claims that name or imply a competitor | Claims not stated outright that a reasonable reader infers |
| How the skill treats them | Heightened scrutiny | Often the same substantiation burden as express claims, with treatment under the applicable advertising regime to be researched |

The comparative fixes narrow the statement or back it with evidence. "Faster than Slack" can stand with head-to-head data the company can defend, or it can be abstracted to "faster than legacy chat tools" with substantiation. "The only platform that does X" is false as soon as anyone else does X, so the skill offers "The first platform to..." where that is true, or simply removing "only". In place of "[Competitor] can't do this", the company shows its own feature and lets the viewer compare.

The implied fixes target the inference. "Finally, a secure alternative" suggests that competitors are insecure, and the skill rewrites it as "Finally, security you can verify". Customer logos shown without context suggest endorsement: "Customers include..." is fine, whereas "Trusted by..." implies more. "Built for healthcare" suggests HIPAA compliance and needs clarifying or qualifying.

Comparative claims also answer to a company setting. The skill tells Claude to read the comparative claims policy in `~/.claude/plugins/config/claude-for-legal/product-legal/CLAUDE.md`. A setting of "never" means every comparative claim is flagged. A setting of "allowed with substantiation" means Claude checks that the substantiation exists.